Someone using the Claude for Legal plugins who wants to find legal skills written by the community needs a place to browse, install and update them. In Anthropic's `claude-for-legal` GitHub repository, that role belongs to `legal-builder-hub`, the Legal Builder Hub plugin, which its README calls "the app store" and aims at all users of the other legal plugins. It searches GitHub registries, `lpm-skills` among them, handles installs and updates, and points out related community skills from within those other plugins.